`mcp-gateway` is not an extra component of MCP tunnels on Claude Platform (research preview). It is a second name for the proxy, Anthropic's routing container. The name appears in the container-internal config path `/etc/mcp-gateway/config.yaml`, and it matches the Helm values prefix `gateway.config.*`. The same proxy goes by `mcp-proxy` as an image name, as a Compose service name and as a Helm container name.